An engineering manager at a travel company inherits a Zoom Contact Center integration and must write the team's maintenance plan. He asks what routine would keep it from being caught out by aging libraries.

The Contact Center versioning reference in the partner-built Zoom plugin, part of Anthropic's knowledge-work-plugins repository, recommends a three-part policy. First, track the SDK version in runtime telemetry, the data the running app reports about itself. Second, maintain a scheduled upgrade cadence. Third, validate critical flows on every release, namely launch/init, engagement events, channel open/close, and rejoin on mobile.

The same reference supplies the background: Zoom enforces SDK minimum versions quarterly, and older SDKs can stop functioning in production without any code change. Telemetry shows the manager which versions are actually running, and the upgrade schedule gives the team fixed dates to move forward.